The sample autonomy-and-safety prompt that Anthropic provides for Claude Opus 4.6 does more than request confirmation before risky actions. Its final paragraph covers what the model should avoid when it hits an obstacle during agentic work:

```text
When encountering obstacles, do not use destructive actions as a shortcut. For example,
don't bypass safety checks (e.g. --no-verify) or discard unfamiliar files that may be
in-progress work.
```